**The `ant apply` plan only lists file names and actions. Too coarse for me. Can I see the actual values?**

Yes, in two ways, and both come before anything changes in the Claude API. In an interactive terminal, the plan ends with this prompt:

```text
Apply these changes? (y)es / (n)o / (d)etails
```

Answer `d` to see the details first. Alternatively, pass `--dry-run`, which prints that same detailed plan and exits without changing anything:

```bash
ant apply . --dry-run
```

For each resource to be created, the details list its fields. For each update, they show a field-by-field diff. Use `d` when you intend to approve after reading, and `--dry-run` when you only want to look. `ant apply` requires `ant` CLI version 1.30.0 or later.